**Filling in `client_id` for an AKS pod's Entra token request**

Two client IDs are at hand when an Azure Kubernetes Service (AKS) pod requests a Microsoft Entra token for the Claude API, and only one fits the `client_id` form field. That field names the caller, which is the pod's managed identity. The audience app registration's client ID, written `<APP_ID>`, describes whom the token is addressed to and goes in the scope `api://<APP_ID>/.default`. Swapping the two in either direction is an error. The value for `client_id` comes from the variable the workload identity webhook injects, `AZURE_CLIENT_ID`.